**"System prompt" versus "System card" for Claude Opus 5.5**

These two similar names refer to separate documents about Claude Opus 5.5. The system prompt page, at https://platform.claude.com/docs/en/release-notes/system-prompts/claude-opus-5-5, shows the prompt that Claude Opus 5.5 uses on claude.ai and the Claude apps. The system card, at https://www.anthropic.com/claude-opus-5-5-system-card, covers the model's safety evaluations and deployment decisions. They also live on different sites: the first belongs to the Claude Platform release notes, and the second is published on anthropic.com.